**Q: I assume I just paste our ERP's API key into the chat so the custom-connector skill can get going?**

No. The `custom-connector` skill in the Claude for Manufacturing plugin never accepts a credential in conversation. Its inputs table says credentials come from customer IT, through a secure path, and that they are never placed in a skill file, a prompt, or the chat. The skill's description puts it in one line: "Credentials never enter the conversation." What you supply in conversation is the system's identity (vendor, product, version, cloud or on-prem, who administers it) and the specific need, while your IT team handles the key itself.